No extra option is needed to see the text when reading a single document (a memory) by ID from a Claude Managed Agents (beta) memory store. The `content` field arrives populated because this read assumes `view="full"` unless told otherwise. The operation is GetMemory, which SDK users know as `retrieve`:

```
GET /v1/memory_stores/{memory_store_id}/memories/{memory_id}
```